**Gaps in the Claude Desktop Usage cost chart**

A gap in the Usage page chart's cost display marked a day with turns that had no estimate, which Claude Desktop did not plot as $0. The same chart showed estimated cost per day, changed to per week at 90 days, and could be switched back to tokens. It required the organization to have cost estimates turned on. This was the estimated-cost view, released for third-party (3P) deployments in v1.40609.0 on 2026-08-27.